**Older code that sets a fixed thinking budget**

An integration written to hand the model a set number of thinking tokens stops working once it points at Claude Sonnet 5: the Claude API answers with a 400 error. What that code uses is manual extended thinking, recognizable by this shape:

```text
thinking: {type: "enabled", budget_tokens: N}
```

Deprecation happened on Claude Sonnet 4.6, and removal followed with Claude Sonnet 5. To repair the integration, drop the manual budget, rely on adaptive thinking, and choose an effort level such as `medium` or `high` to tune depth and token usage.